`Data` is the one property that a caller has to set on `Base64PdfSource`, the Claude C# SDK class for a PDF encoded as base64. It takes the base64 string. The class supplies its other two values by itself: `Type` becomes `"base64"` and `MediaType` becomes `"application/pdf"`. The finished object serves as the `Source` of a `DocumentBlockParam`.

```csharp
new DocumentBlockParam {
    Source = new Base64PdfSource { Data = base64String },
}
```